Grace manages a dog-grooming salon and has picked four of her old text replies for a prompt that will let Claude, in an app on Claude Platform, draft new ones. Each reply looked fine when she chose it. She hasn't yet seen them side by side.

One step remains before using them as prompt examples: read all the example replies together and take out anything that repeats by accident. Claude can copy whatever the examples share, so an unwanted habit may be reproduced. A brewing tip in every reply from a coffee roaster is a typical case.

Lined up on one screen, Grace's replies all mention a spring discount that has long ended. She deletes that line from each. She leaves their short length and cheerful tone alone, because those are the qualities she wants copied.